`client.beta.sessions.events.stream` in the TypeScript SDK gives no guarantee that one connection covers a whole Claude Managed Agents turn. The stream can fail, and it can also end with no error while the turn is still in progress. A client therefore reconnects until it has read the status event that ends the turn: `session.status_terminated`, or `session.status_idle` with a `stop_reason.type` other than `requires_action`.